Porting a Python admin script to shell looked like a copy-and-paste job for a developer at a veterinary scheduling product. He kept the dots and underscores from his SDK calls and ended up guessing at what each terminal command for his Anthropic organization is called.

The `ant` CLI names Claude Platform Admin API commands by a regular pattern. Every command starts from `ant beta:organization`. Sub-resources are joined with colons, and hyphens replace the underscores of the Python SDK's `client.beta.organization` accessors:

| Python accessor | CLI suffix |
| --- | --- |
| `.workspaces.members` | `:workspaces:members` |
| `.api_keys` | `:api-keys` |
| `.rate_limits` | `:rate-limits` |
| `.service_accounts` | `:service-accounts` |

The operation follows after a space:

```bash
ant beta:organization:api-keys list
ant beta:organization:rate-limits list
```

Renaming does not change credentials. The `:service-accounts` commands require an `org:admin` OAuth token and reject API keys.